**How the functions for charts 03, 04 and 28 end**

The example functions for charts 03, 04 and 28 in Task 4 of the initiating-coverage skill, part of the equity-research plugin in Anthropic's `anthropics/financial-services` repository, finish with the same four steps. Each calls `plt.tight_layout()`, saves a PNG through `plt.savefig` with `dpi=300`, `bbox_inches='tight'` and `facecolor='white'`, calls `plt.close()`, and prints a "✓ Created:" confirmation with the filename. Chart 03 shows the pattern:

```python
plt.tight_layout()
plt.savefig('chart_03_revenue_by_product_stacked_area.png',
            dpi=300, bbox_inches='tight', facecolor='white')
plt.close()
print("✓ Created: chart_03_revenue_by_product_stacked_area.png")
```